# Worked example: a non-US company whose card address does not match its office

A design studio based in Lisbon subscribes to a self-serve Claude Team plan. It pays with a card whose billing address is in Madrid. The studio's staff in Lisbon are the people who use Claude.

**Which address should the account show?** A Claude billing address should represent the primary place of business that receives the product. Here that place is Lisbon.

**Option 1: Update the payment method.** On Pro, Max and self-serve Team plans, the way to update the billing address is to open Settings > Billing and click "Update" to the right of the current payment method. If the studio has a payment method with the Lisbon address, this route is enough.

**Option 2: Keep the Madrid card and ask for a different address.** The studio prefers to keep paying with the existing card. It now needs a billing address that differs from its payment method address, which requires contacting Anthropic's Support team with documentation that verifies its primary business location. As a non-US customer, the studio provides a VAT registration certificate, and the certificate must match the location being requested. A certificate for a location other than the requested one would not meet that condition.

**What changes after verification?** Once Support verifies the Lisbon address, the billing address stops updating automatically when the payment method changes. If the studio replaces the Madrid card with another card a few months later, the swap does not automatically change the verified Lisbon address.